**I just added a hostname to the egress allowlist on our self-hosted Claude Managed Agents server. Is saving the file enough, or is there another step?**

There is another step: you have to apply the change. The list is the server's `egress.allowed_hostnames` setting, which decides which hosts the egress gateway, the proxy between sandboxes and the internet, connects to.

On Docker Compose, the list comes from `CMA_EGRESS__ALLOWED_HOSTNAMES` in `.env`, with commas between hosts. After editing it, run:

```bash
docker compose up -d
```

On Kubernetes, use the deployment's procedure for applying a change to the settings file, titled "Apply a change to the settings file". This matters for environment variable credentials, since each host in a credential's `allowed_hosts` must be on the server's list.